Stuck on her first server, hobbyist programmer Amara starts drafting a GitHub issue titled "How do I get this to connect?" in one of the Model Context Protocol (MCP) repositories. Nothing is broken as far as she can tell; she simply doesn't know how to use the thing yet. That kind of post does not belong there. The MCP project asks people not to post usage questions in its GitHub repositories, and it stopped taking them there because of spam. Issues are the place for a bug, typo or unclear text in the specification or docs, or for a problem with an SDK or tool. Since Amara's goal is to build with MCP, the suggested starting points are the server and client guides, the SDK list and the MCP Registry.